**Q: "Something went wrong starting a session. Try again in a moment." That tells me nothing. I was about to go through our Claude Tag environment and repository settings one by one. Where should I start?**

Start with a retry and leave the settings alone for now. Claude Tag posts this text as its catch-all for session-start failures that don't map to a more specific message, so the cause varies, but it is usually transient. Mention Claude again in the same Slack thread before you change any configuration, because the retry usually clears it. When Claude can name the cause, it posts a specific message instead, for example one about a repository that isn't available or a setup script that failed. If one of those appears, follow the fix for that message.